After each role change, Aisha's onboarding bot posts a chat message such as "Done". Teammates at her game studio keep asking which person got which role in which Workspace, and she would like the bot to report that from the server's answer instead of repeating what it sent.

The bot calls the Claude API's beta Update Workspace Member endpoint, which returns a `BetaWorkspaceMember` object. Anthropic's example of a 200 response looks like this:

```json
{
  "type": "workspace_member",
  "user_id": "user_01WxYzAbCdEfGhJkMnPqRsTu",
  "workspace_id": "wrkspc_01AbCdEfGhJkLmNpQrStUvWx",
  "workspace_role": "workspace_admin"
}
```

Aisha builds the message from three of these fields: `user_id` for the person, `workspace_id` for the Workspace and `workspace_role` for the role. The fourth field, `type`, has the value `"workspace_member"` in the example.